Artifacts fall outside the coverage of zero data retention (ZDR), according to Anthropic's December 1, 2026 changelog entry on Claude Design. This matters because Claude Design is now an artifact type in Claude. Moving projects there from the standalone site at claude.ai/design becomes possible after an Owner turns on artifacts, which is the condition set for organizations with ZDR for Claude Code.